After two years of drafting grant proposals with Claude, Tomasz tries to save his history for a replacement computer. The dialog stops him with "This export is over the import limit of 20 GB or 5,000,000 files."

In Claude Desktop on third-party (3P), the quickest way past this message is a smaller export. If the dialog offers **Shorten date range**, Tomasz clicks it, selects a shorter range, and clicks **Export**.

He may prefer to bring every session. In that case he asks his administrator to copy his data, which means copying his application-data directory and related folders to the same paths on the new device. A copy works on devices configured through MDM or the Enterprise Admin Console, needs the same platform, OS user name, and home-directory path, and replaces any data already on the new device.